`onFailedToStartSmartSummary(bool bTimeout)` is the Zoom Meeting SDK for Windows callback that reports a failed start of Smart Summary, Zoom's AI-generated meeting summary feature. Its single parameter tells the two causes apart. When `bTimeout` is true, the request timed out. When it is false, the host or cohost declined the request. The Zoom plugin in Anthropic's knowledge-work-plugins repository shows both branches:

```cpp
void onFailedToStartSmartSummary(bool bTimeout) override {
    if (bTimeout) {
        // Request timed out
    } else {
        // Host/cohost declined the request
    }
}
```